**Turn scope, set by one field**

`"clear_at": "next_user_message"` is the setting that limits a Claude API `role: "system"` message to one turn. The message applies until another user message follows it, which fits a reminder about the step in progress. Requests that use the field need the beta `mid-conversation-system-clear-at-2026-08-21`.

```json
{"role": "system", "clear_at": "next_user_message", "content": "Summarize the search results before opening any link."}
```

One model has a limit on frequency: with Sonnet 5.5, a per-turn reminder should not come after every tool result, either as this system message or in any other form.